**Managing user profiles from TypeScript in the beta namespace**

Making, reading or changing a user profile returns a `BetaUserProfile`; listing profiles returns a `BetaUserProfilesPageCursor`, and removing one returns a `BetaDeletedUserProfile`. A change is sent with POST to the profile's own URL. In the Anthropic TypeScript SDK, these five beta operations are `create`, `retrieve`, `update`, `list` and `delete` on `client.beta.userProfiles`. The code names the SDK client `client` and writes request parameters as `params`.

```ts
// POST and GET /v1/user_profiles
client.beta.userProfiles.create({ ...params });
client.beta.userProfiles.list({ ...params });
// GET, POST and DELETE /v1/user_profiles/{user_profile_id}
client.beta.userProfiles.retrieve(userProfileID, { ...params });
client.beta.userProfiles.update(userProfileID, { ...params });
client.beta.userProfiles.delete(userProfileID, { ...params });
```